**Keeping many skills available without filling the context**

An AI agent can have a large collection of skills ready while spending little context on them, provided that complete instructions stay unloaded until a task needs them. Names and descriptions are read at startup, and the full `SKILL.md` text is read only on a match with a description. That loading behavior, termed progressive disclosure, is how agents handle the open Agent Skills format.